A developer building a lesson-planning app adds one short block to her agent's definition and lists no helpers. In testing, the agent hands parts of a curriculum to helpers she never created, and she suspects a leftover configuration.

```json
{
  "multiagent": { "type": "multiagent_20261001" }
}
```

These are the defaults of multiagent orchestration in Claude Managed Agents (beta). With the `multiagent_20261001` type, two settings are enabled by default: `subagents`, which lets the agent delegate tasks, and `workflows`, which lets it write a program that runs many agents in the background. Each of the two also has `inline_agents` enabled. That setting covers agents that the agent or a workflow defines itself, which explains the unfamiliar helpers. If she wants tighter control, she can turn subagents or workflows off, or limit the agent to agents that she lists. This type is not available on Amazon Bedrock.